An MCP server that offers nothing but the deprecated SSE transport can still be connected to an agent in the Claude Managed Agents beta. What makes this possible is a fallback that happens automatically. For anyone building or updating a Model Context Protocol server for Managed Agents, the transport the server should support is MCP's streamable HTTP.